Fetching one trigger attempt of a Claude Managed Agents (beta) deployment, rather than a whole list, takes only the run's ID. When the prompt to look is a `deployment_run.*` webhook event, the ID is already in the payload at `data.deployment_run_id`. Placing it in `GET /v1/deployment_runs/{deployment_run_id}` calls GetDeploymentRun, available as `client.beta.deployment_runs.retrieve` in Python and `client.beta.deploymentRuns.retrieve` in TypeScript.